Eight cents per attempt and less than one point of pass rate separated two otherwise matching configurations in Anthropic's 134-task coding benchmark (Claude Managed Agents, October 2026). Each paired a Claude Opus 5.5 orchestrator with Claude Haiku 5.5 subagents at `medium` effort. One scored 68.8% for $3.35 USD an attempt, or $4.86 USD per pass. The other scored 67.9% for $3.27 USD, or $4.81 USD per pass. The second differed by having a 113-word delegation prompt as the orchestrator's system prompt.